**Q: Why does the employment-legal investigation intake ask what type of investigation it is, and what are the choices?**

The type lets the internal-investigation skill, in Anthropic's claude-for-legal repository, suggest the right sources checklist for the matter. The intake offers five choices:

- **HR:** harassment, discrimination, retaliation
- **Financial misconduct:** expense fraud, procurement irregularities, embezzlement
- **Executive misconduct:** COI (conflict of interest), undisclosed relationships, governance failures
- **Whistleblower:** retaliation for protected activity
- **Other:** described briefly by the user

A concern about expense fraud, for example, falls under financial misconduct, while an undisclosed relationship falls under executive misconduct. Claude then presents the generated checklist to the attorney and asks whether it fits the matter.